Rafael, a technical writer, asked Claude Code to draft an entire installation manual in one reply. The text stopped before the end, and an error followed:

```text
API Error: Claude's response exceeded the ... output token maximum. To configure this behavior, set the CLAUDE_CODE_MAX_OUTPUT_TOKENS environment variable.
```

The reply reached the largest number of output tokens the request allowed and was cut off at that point. In this form of the message, the limit is configured with the `CLAUDE_CODE_MAX_OUTPUT_TOKENS` environment variable. Its value is capped, so Rafael can't raise it without bound.

He should read the wording closely, because a second form names `a request sent without streaming`, and the variable cannot raise that 64,000-token limit. For the manual at hand, he can reply `continue` in his interactive session to ask for the rest, or request one section per reply.